**Q: My Claude Code subagent gets everything it needs from the task Claude hands it. Can I stop it from loading all my CLAUDE.md files?**

Set `omitClaudeMd: true` in its frontmatter, available from Claude Code v2.1.271. The subagent then starts with no user, project, or local CLAUDE.md files in its initial context, which fits an agent that relies entirely on the delegation prompt.

```yaml
---
name: repo-auditor
description: Audits a large repository and reports what it finds
omitClaudeMd: true
---
```

Two limits apply. Managed policy files still load, unless the subagent is itself a managed subagent, meaning one deployed by organization administrators. The field also does nothing when the agent runs as the main session agent through `--agent` or the `agent` setting.